# Review comments on a draft Claude Tag admin policy

An admin on a Team plan drafted four rules for Claude Tag, the Claude teammate that works in Slack channels. The reviewer's comments follow each one.

> **Rule 1.** Turn on mention-only mode for the whole organization.

No such organization-wide setting exists. Rewrite this as a per-channel task: set `How Claude participates` to `Only when @-mentioned` on the channel's General tab in Organization settings, on its Configure page, or by telling Claude Tag in the channel. The choice then holds for everyone there. With `Channel member edits` set to `Block`, members can use neither the Configure page nor the spoken request, but a channel manager keeps the Configure page.

> **Rule 2.** Remove Claude Tag whenever someone invites it to an off-limits channel.

Block it in advance instead. A Blocked channel pattern in the Advanced settings keeps it out of matching channels even after an invitation, and a channel's `Enable Claude Tag in this channel` switch does the same for that one channel. On our Team plan, those patterns are also how we fence it to chosen channels.

> **Rule 3.** Only Owners can correct what Claude Tag remembers.

This is half right. An Owner can read, edit or delete memory files from the ⋯ menu on a workspace's or channel's page. Anyone in a channel can also ask Claude Tag what it remembers and tell it to update or forget an entry.

> **Rule 4.** Give each user a spend cap and bill it back.

Caps apply per organization and per channel only, and channel and group DM work bills to the organization balance. The one built-in per-person limit covers one-to-one DMs from people without a connected Claude account. Bill-back uses the Analytics API's cost endpoint, which requires Enterprise.